**I stream replies with the Anthropic Python SDK and planned to call `get_final_message()` and then read `_request_id` from the result. That should match the non-streaming case, shouldn't it?**

No. A message that the SDK builds from a stream raises `AttributeError` when you read `_request_id`, and a nested object does the same. The property belongs to the top-level object that a method returns. With the streaming helper, ask the stream for the ID inside the `with` block, and notice that the name has no leading underscore:

```python
from anthropic import Anthropic

client = Anthropic()
with client.messages.stream(
    max_tokens=1024,
    messages=[{"role": "user", "content": "Say hello there!"}],
    model="claude-opus-5-6",
) as stream:
    print(stream.request_id)
```